Three situations come up with ID tokens from the Sign in with Claude beta, and each points to its own fix. A library or service that wants RS256 but is capable of ES256 only needs to be set to ES256. One with no ES256 support calls for switching the app to RS256 in the Claude Console. An app without a library that picks the signing key has to verify the signature itself. When the token header's `alg` doesn't match expectations, or no library is present, the earliest approach in that sequence that applies is the one to use.